**Files that are gone by the time an approval arrives**

An approver who takes a long time to respond may find that the session's container, along with the files the agent had in it, no longer exists. This can happen when a Claude Managed Agents session on Amazon Bedrock (beta) uses AgentCore Runtime as its sandbox. The session itself keeps waiting, because nothing times out a tool call that is held for approval. It stays paused until the client either interrupts the session or answers what Claude Managed Agents calls the confirmation request.